**Checking a feature against three data arrangements**

A developer who wants to know whether a Claude API feature fits legacy zero data retention (Legacy ZDR), Enterprise Frontier Safeguards ZDR (EFS ZDR, in beta) or HIPAA readiness will find one of three answers: fully eligible, eligible with a qualification, or not eligible. These appear as "Yes", "Yes (qualified)" and "No" in Anthropic's feature eligibility tables. The model matters too. When the request goes to a Covered Model, one that normally requires 30-day retention, a Legacy ZDR "Yes" counts only for organizations qualified to run that model under Legacy ZDR.